**Reference: the 12 tools of the Jasper plugin for Claude**

The Jasper plugin, which appears in the Claude Marketplace on claude.com under the tagline "Keep every Claude session on-brand," provides 12 tools. Sorted by the pattern of their names, they divide into three groups of four.

| Name pattern | Tools |
|---|---|
| Begins with `get-jasper-geo-` | `get-jasper-geo-analyses`, `get-jasper-geo-run`, `get-jasper-geo-recommendations`, `get-jasper-geo-trends` |
| Begins with `get-jasper-`, without `geo` | `get-jasper-agents`, `get-jasper-audiences`, `get-jasper-brand-voices`, `get-jasper-style-guides` |
| Begins with another verb | `generate-content`, `run-jasper-agent`, `search-knowledge-base`, `upload-attachment` |

The first row holds the plugin's four GEO tools, a third of the total. Their names end in analyses, run, recommendations and trends. Eight of the 12 names start with `get-jasper-`.

Several names echo the features that the marketplace listing describes. The listing says that the plugin brings brand voices, audiences, style guides, knowledge as context and product details from Jasper into Claude, together with agents for GEO and for multi-language translation. Brand voices, audiences and style guides each appear in a tool name: `get-jasper-brand-voices`, `get-jasper-audiences` and `get-jasper-style-guides`. Knowledge appears in `search-knowledge-base`. Agents appear twice, in `get-jasper-agents` and `run-jasper-agent`. Product details and translation are among the listed features, although neither term occurs in any of the 12 tool names.